**Q: How does my Python browser toolset driver report open tabs, downloads and native dialogs? Is that optional?**

It is required. Every `browser_toolset_20260801` driver implements `_browser_state(context)`, which the Anthropic Python SDK calls after every call, including failed and refused ones. Return every open tab and drain your state changes:

```py
def _browser_state(self, context: BetaToolsetCallContext) -> BetaBrowserState:
    return BetaBrowserState(
        tabs=[{"tab_id": t.id, "title": t.title, "url": t.url, "active": t.active} for t in self.backend.tabs()],
        state_changes=self.backend.drain_changes(),
    )
```

Here `self.backend` is your own object. State changes cover tabs opened and downloads (the generated `BetaBrowserStateChange*Param` types). They also include a `BetaDialogDismissed(kind=..., message=...)` for every native dialog you dismiss, since no member tool answers a dialog. Catch failures inside this method, because an exception from it stops the run.